Priya handles the budget for a software team, and in early November 2026 a colleague mentioned that Anthropic had recently released a new way to report on Claude spending. She wanted to know what it was, when it arrived, and whether her kind of account could use it.

The release was the Usage and Cost Analytics API. Anthropic announced it in the Claude changelog on October 29, 2026, and labelled it a beta. The entry listed two account types, Enterprise and API. The API reports token usage and cost for Claude Console and Claude Enterprise organizations. Priya's team builds on the API, so their account type was one of the two named. Because the API was in beta, each request needs the header `analytics-usage-cost-2026-08-24`.